Copy the response entry, label the copy as lacking an activity, and bring its `status` and `state` up to date whenever a run shows the attestation. The decision table in the Compliance API's daily Security posture check then reads this record as if it were an `attested` activity timed at the entry's `attested_at`, carrying whichever value pairs with its `status`, where one exists. These steps produce and maintain the row 10 placeholder, used when an attestation appears without its Activity Feed activity.